Blocking every downtime row without a `safety_flagged` field would empty the morning production report, because rows from a plant's MES or historian export never carry that field. A missing flag on such a row has no meaning. These rows are not contract records, unlike the ones that `breakdown-diagnosis` produces, and they pass through unchanged. That limit on the safety block is part of `daily-production-report`, a skill in Anthropic's Claude for Manufacturing plugin.